**Why milliseconds for MCP's `ttlMs`? Nobody caches a tool list for half a second.**

The unit was chosen for the whole protocol, not only for tool lists. SEP-2549 ("TTL for List Results", a Model Context Protocol proposal created 2026-04-09) picked integer milliseconds over seconds so that every TTL, or time to live, in MCP uses a single unit. MCP Tasks has use cases for sub-second TTLs, and milliseconds give one consistent representation that covers those too. The proposal also describes integer milliseconds as precise enough while simple to implement and understand. A five-minute freshness window on a `tools/list` result is therefore written `ttlMs: 300000`. The SEP is a Final, historical record, and the current specification holds the authoritative requirements.